**Microsoft Foundry and cited answers from our own documents**

*Foundry is the platform my team has. What are my options for getting Claude to attribute answers to passages we retrieve?*

Use `search_result` content blocks through the Messages API, which Microsoft Foundry offers for all models. Send them in a tool result or directly in a user message. Citations are off by default for search results, so enable them explicitly:

```json
{
  "type": "search_result",
  "source": "https://docs.company.com/guide",
  "title": "User Guide",
  "content": [{ "type": "text", "text": "Important documentation..." }],
  "citations": { "enabled": true }
}
```

All search results in one request must share the same citation setting, or the request errors. Plan around the Messages API here, since Managed Agents is not listed for search results on Microsoft Foundry.